**When the F1 score is useful**

The F1 score, which balances precision and recall, is described in the Claude Cookbook's retrieval augmented generation (RAG) guide as particularly useful when a single metric is needed to evaluate a retrieval system. It helps especially with uneven class distributions. It also fits scenarios in which two kinds of error both matter: false positives, meaning irrelevant chunks that were retrieved, and false negatives, meaning correct chunks that were missed.